"DeepResearch Bench II: Diagnosing Deep Research Agents via Rubrics from Expert Report" (Li et al., arXiv:2601.08536, 2026) defines a benchmark of 132 tasks in 22 domains, each graded against expert-derived binary rubrics. Anthropic's cost-and-intelligence guide for the Claude Platform measures Claude models on 50 of those tasks, half in English and half in Chinese. Claude Opus 4.6 did the judging in place of the judge that the original benchmark uses. An Anthropic judge may favor the house style, and Anthropic's scores cannot be compared with the benchmark's leaderboard.